Default routing filters its candidates before a retry runs. In the Claude API's server-side fallback beta, `"fallbacks": "default"` (header `server-side-fallback-2026-07-01`) drops a model you can't access without raising an error. It skips models that lack async tools support when the request uses async tools, and it drops a model that would resize an image marked `"oversized_image": "error"`. The refusal stands when its category has no recommended model, or when removing inaccessible models leaves none. If the requested model has no fallback models, the request runs on that model alone.